`items.limits`, in the `anthropic_workspace_rate_limits` data source of the Anthropic Terraform provider, lists a workspace's limiter values for one rate-limit group. Each element has four read-only attributes: `type`, `value`, `org_limit` and `source`. The String `type` names the limiter type, with `requests_per_minute` and `input_tokens_per_minute_cache_aware` as examples.